**Q: We use both Okta and Entra across our business units. Can Claude handle two SSO systems, or do we have to pick one?**

You may not have to pick. A parent organization enrolled in Claude's centralized management can connect more than one identity provider, each with its own SSO and its own directory sync. A related option, split domains, lets a single email domain be routed through several identity providers. Both features are in beta, and they are offered to parent organizations enrolled in centralized management on Enterprise plans and Claude Platform. Check that your parent organization is enrolled first, since enrollment is the condition for connecting Okta and Microsoft Entra side by side in this way.